Novelists upload whole manuscripts to an editing tool that checks continuity. Its developer feeds the book to a model one chapter at a time, so the tool never notices that a character who sold her car in chapter 3 is driving it in chapter 28.

Long-context handling is one of the strengths of current Claude models, alongside reasoning and coding. The context window, the amount of text a model can work with at once, is 1M tokens on Claude Fable 5.2, Claude Opus 5.6, Claude Sonnet 5.6 and Claude Haiku 5.5, with a maximum output of 128K tokens. A manuscript that fits in the window can be sent whole, and spotting the contradiction is then a reasoning task over the full text.

Limits differ on some older models: Claude Opus 4.5 and Claude Haiku 4.5 have 200K-token windows. The Models API returns `max_input_tokens` for every available model.